**Scan project events with no authorization route**

Creating a Claude Code Security scan project involves no project relationship, and neither does an automated change to one. For those two cases, the Compliance API feed (`GET /v1/compliance/activities`) records no authorization route. A third case looks the same: entries that predate the field's introduction. Code that parses `claude_code_security_scan_project_updated` activities should therefore treat `access_via`, the field that describes how the actor was authorized, as optional.